**Q: I have a Claude-powered app and no test harness at all. I'm using the claude-api skill to build an eval. Do I write the runner from scratch?**

No. When there is no existing runner to adapt, start from the scaffold that ships with the claude-api skill, `shared/evals/report/runner-scaffold.mjs`. Copy it into your project repo and fill in three functions: `loadCases`, `runCase` and `gradeCase`. They line up with the three parts of an eval: a set of input examples, a way to run your app against each input, and a way to grade each output. Supporting machinery such as resume, backoff and a failure sidecar is already in the scaffold, so your work goes into those three functions.